**Two candidates for my backup list: Claude Sonnet 5 and Claude Opus 4.8. My requests use per-message effort. Any problem?**

They behave differently under the Claude API's server-side fallback beta. Per-message effort is delivered as a `system` message, so it follows the same rule as mid-conversation changes: every model in the `fallbacks` list must support `system` messages. Claude Sonnet 5 doesn't, which rules it out for any request using either feature.

Claude Opus 4.8 raises no error over per-message effort, but it ignores the setting, so an attempt on that model won't apply the effort you asked for in the message. Whichever you choose must also be a permitted fallback model for the model you requested.